**Q: After resuming a Claude Managed Agents session, my PHP log prints some agent replies twice. Is that an SDK bug?**

It's the overlap between history and the live stream. An event that arrives while you list history can show up in both places, so you filter by event ID. With the stream already open (beta `streamStream()`), record each past ID as an array key, then check with `isset()` while tailing:

```php
$seenEventIds = [];
foreach ($client->beta->sessions->events->list($session->id)->pagingEachItem() as $event) {
    $seenEventIds[$event->id] = true;
}

foreach ($stream as $event) {
    if (isset($seenEventIds[$event->id])) {
        continue;
    }
    $seenEventIds[$event->id] = true;
    // handle the new event
}
```

The second loop also marks every new ID as seen. Paused tool calls in the history still need answers, so inspect those events as you record them.